# Troubleshooting: users' settings reset after an MCP server was renamed in Claude Desktop on 3P

**Symptom.** An administrator of Claude Desktop on 3P (third-party) changed the `name` of an entry in `managedMcpServers`, the managed-configuration key that pushes MCP servers to an organization's devices. Now a server that some users had switched off is running again, tools that they had blocked are usable, and their device sign-in is gone.

**Cause.** The `name` is a required string that must be unique among the entries, and users' state is tied to it. A rename wipes each person's on/off choice, tool permissions and device sign-in, so their own choices start over.

**Other effects to check.**

1. Plugin servers. An entry's policy extends to a plugin's server that shares the entry's URL or name, and that server then follows the entry instead of `orgPluginSettings`. If the match was made by name, the entry's `toolPolicy` (its per-tool approval rules) may no longer reach the plugin's server after the rename.
2. Admin Console rules. A permission policy's rules for the server do not move to the new name. They have to be entered again.

**Fix.** If the rename was not needed, put the old name back on the entry. That restores users' choices and tool permissions. If the new name has to stay, re-enter the permission policy's rules in the Admin Console, confirm that any plugin server still matches by URL or name, and tell users to review which servers and tools they want on.

**Avoid a follow-up mistake.** The freed-up old name should not be given to a different server. That server could inherit the choices that users made for the original one.